**Q: I keep seeing different Zoom "token" endpoints for a meeting. Which one is for local recording, and which is for streaming?**

The last segment of the path tells them apart. According to the Zoom Meetings API reference bundled with the Zoom plugin for Claude (anthropics/knowledge-work-plugins), these three are `GET` requests on a single meeting:

```
GET /meetings/{meetingId}/jointoken/local_recording   meetingLocalRecordingJoinToken
GET /meetings/{meetingId}/jointoken/live_streaming    meetingLiveStreamingJoinToken
GET /meetings/{meetingId}/token                       meetingToken
```

The first returns the meeting's join token for local recording, and the second returns its join token for live streaming. The third has no `jointoken` segment and gets the meeting's token. The names on the right are operation IDs from Zoom's OpenAPI document. The recording and plain token calls are tagged In-Meeting Features, while the streaming one is tagged Live streaming. The base URL is `https://api.zoom.us/v2`.